**So the matter-workspace skill just points at the active folder and follows the cross-matter setting, without making those calls itself?**

That is accurate. In the commercial-legal plugin (anthropics/claude-for-legal), the matter-workspace skill does not auto-route outputs. It tells the substantive skill, meaning the one doing the actual legal work, which matter folder is active. That substantive skill decides where to write and what to put there.

The same restraint applies to reading files from other matters. Whether cross-matter reading is appropriate is not something the matter-workspace skill decides. It reads the `Cross-matter context:` flag in the practice-level CLAUDE.md and obeys it.